The TwinMind connector for Claude works with the user's existing TwinMind account, according to the app's listing in the Claude marketplace. TwinMind is an AI meeting memory app that automatically captures and transcribes meetings, and the connector lets Claude search notes and summaries, retrieve action items, and fetch transcripts.